An automated test for a warehouse pick-list assistant turns off the company's encryption key, waits thirty seconds, calls Claude's Messages API and asserts that the call fails. The call succeeds, and the test goes red.

The assertion assumes an immediate cutoff that Claude Platform doesn't promise. With customer-managed encryption keys (CMEK), disabling the key in your key management service (KMS) or revoking Anthropic's access can take up to 1 hour to apply, and requests in flight during that hour might still succeed. After that, requests fail. Within about an hour of the key being disabled, Anthropic can no longer decrypt the data the key protects.

A better test accepts either outcome during the first hour and checks for failure only afterwards. For a disabled key, the Messages API failure to expect is a 400 error with the code `cmek_key_disabled`.